Guests are happy with a hotel chain's concierge bot, but finance says the Claude bill is too high. The developer's first idea is to move to a smaller model.

Claude Platform offers an earlier step. When costs are too high and quality is fine, try lower effort on the model already in use. Effort is a level chosen for each request, and it is a tradeoff lever: it exchanges cost for intelligence, so the developer should check the answers after lowering it.

The rule for the opposite symptom has two branches. If quality is not good enough and effort was lowered, restore it. If effort was never lowered, try the next model tier up at its default effort, for example moving from Claude Sonnet 5.5 to Claude Opus 5.5.